When someone asks for a new game, or for improvements to one, a skill in the Claude marketplace is described as intended for that request, and it applies to both 2D and 3D games. Its description closes with the claim "Makes it look finished." That skill is named video-game-studio, and it comes with the plugin Video Game Studio.